**Q: Does `get_page_text` just dump the HTML? I haven't used Claude's browser tool before.**

It doesn't return markup. In the Claude API's browser use tool (`browser_toolset_20260801`), `get_page_text` gives back the text that is visible on the page, as plain text, with priority on the main article content. It fits articles, documentation, and other pages that are mostly prose, and its only input is an optional `tab_id`. Your application implements the call in its own browser, and it should extract rendered text instead of raw DOM source so hidden text stays away from Claude. Treat whatever comes back as untrusted. For page structure with element references, `read_page` is the member that returns the accessibility tree.